An analyst at a software firm built a weekly chart of how often people open Claude Design projects. The chart has gone flat, although designers are plainly still working, and he suspects a bug in his script.

His chart counts `design_project_viewed` events from the Claude Compliance API endpoint `GET /v1/compliance/activities`, and that activity type is retired. Reads of Claude Design project content are no longer recorded, so the type cannot measure current use. Events of this type may still turn up in feeds for reads that happened while it was active.

For those older events, the actor is the person or party who read the content, and the `surface` field states the kind of read: a project open, a full-content read, a single-file read, a saved-version read, or an export request.

```http
GET /v1/compliance/activities?activity_types[]=design_project_viewed
```